A warehouse operations lead named Tomás types `@Claude` with a question about a shipping schedule in his team's Slack channel. No reaction appears and no reply arrives, and sending the message again changes nothing.

Total silence from Claude Tag, Claude's Slack integration, has several possible causes, ranging from a missing app to a channel that is turned off. Three checks separate them, and Tomás should run them in order:

1. Is the Claude app installed in this workspace? Typing `@Claude` should autocomplete to an app with an app badge.
2. Is Claude in this channel? He types `/invite @Claude` in the channel's message box, not in a thread reply.
3. Is Claude Tag turned on for this channel? He mentions Claude again after the invite. It either reacts and replies or posts a notice that needs the admin of the organization's claude.ai account.